`tests/test_diagnose_device.py` holds the 5 tests that checked the `diagnostics` tool, with no model involved, in the support-desk as-tool example run of Anthropic's single-agent-loop-kit repository (2026-10-09). That run changed the `diagnostics` subagent so that it is called as a tool with a structured result. The tests confirmed three behaviours. A call with no serial number is refused before any model call. A result that is prose, misses a field, has a bad confidence value or has an extra field comes back marked low confidence with a caveat. An empty result is an error.